**Worked example: an agent that gains a tool partway through a task**

Suppose a developer builds a research agent on the Claude API using Claude Opus 5. The agent begins with a single tool, a search function that Claude can call. Several turns in, the task turns out to require a calculation, and the developer wants to give the agent a second tool for it. The conversation is also using the prompt cache, which reuses repeated prompt content across requests at a saving, and the developer would like to keep that saving.

Anthropic's mid-conversation tool changes beta covers this situation. Claude Opus 5 was one of four models on which the feature was in beta as of July 24, 2026, along with Claude Opus 4.8, Claude Fable 5, and Claude Mythos 5. To use it, the developer sends this header with the agent's requests:

```
mid-conversation-tool-changes-2026-07-01
```

The conversation can then proceed as follows. In the early turns, the tool list holds only the search function. On the turn where the calculation comes up, the developer adds the second tool. Once that work is done, a later turn can remove it again.

Anthropic's changelog states that through such additions and removals "the prompt cache stays intact, so an agent can pick up a tool when a task needs it and keep the savings." For this developer, the tool list does not have to be fixed at the first turn, and the calculation tool can wait until the task calls for it.